Pattern 2 in "Retrieve Meeting Details and Subscribe to Events", a guide in the Zoom plugin for Claude (anthropics/knowledge-work-plugins), is REST API + WebSockets, meant for server-side low-latency events. It chains two of the plugin's skills, `zoom-rest-api` followed by `zoom-websockets`. The guide recommends it in four situations: when latency must be lower than webhooks provide, in security-sensitive industries (since no endpoint is exposed), when communication has to be bidirectional, and for real-time dashboards and live monitoring.